Read access to Terraform state is, for Managed Agents resources under the Anthropic Terraform provider (beta), also read access to much of an agent's definition. State stores these in plain text:

* Agent system prompts
* Custom tool schemas
* Memory content
* Skill files written with the `content` argument

A skill file given as `source` is stored only as a hash, and write-only arguments such as vault credential secrets aren't stored.